An engineer contributing to Anthropic's TypeScript SDK adds cancellation to a long-running helper, so that stopping the outer operation also stops the inner one. A colleague warns her that this kind of wiring can keep memory alive after the work has finished.

The CLAUDE.md in anthropics/anthropic-sdk-typescript lists "Leaking through abort listeners" as a common mistake. An abort listener is a callback that runs when an operation is cancelled. The guide points to existing code as the model: `makeCleanup` in `src/internal/request-signal.ts` builds its listener in a separate function, as `_makeAbort` does.

For connecting one abort controller to another, the instruction has two parts. She links the controllers with `linkAbort`, and she calls the cleanup function that `linkAbort` returns. Linking without making that second call leaves the rule half followed.